**Should I resend my `system.message` before each user turn?** *I told the agent "report all amounts in euros" once, and assumed it expires after the next reply.*

It doesn't expire after one turn, so a single send is enough. A `system.message` event in Claude Managed Agents (beta) appends system-level context that covers the current turn and the turns after it.

```json
{
  "events": [
    { "type": "system.message", "content": [{ "type": "text", "text": "Report all amounts in euros." }] }
  ]
}
```

The event does depend on model support, and the check looks at the agent's primary model only. No other model counts. Claude Opus 4.8 and later, Claude Sonnet 5.5 and later, Claude Haiku 5.5, and Claude Fable and Claude Mythos 5, 5.1 and 5.2 qualify, while Claude Sonnet 5 does not.